Everything from an eval run of a bike-repair troubleshooting assistant goes into one long console log. Finding what Claude said on a squeaky-brake case means scrolling, and the developer also maintains a score table by hand.

Eval hill-climbing (`/claude-api hillclimb`), the loop of changing a Claude-powered app and re-running a fixed eval, sets a layout for this. The runner writes three kinds of output to the round's directory, `vN`:

```
vN/results.jsonl               per-case results
vN/summary.json                the aggregate
vN/traces/<id>_rep<k>.json     every case's transcript
```

In the trace name, `<id>` identifies the case and `<k>` the repetition, so each squeaky-brake transcript is a file of its own.

The score table, `trajectory/scores.tsv`, is not the runner's job. The report builder, in either its full or lite form, regenerates it from those files.